**`ValueError` or missing invocation metrics on Bedrock after upgrading `anthropic`**

Two symptoms can appear when a Bedrock project moves from 0.x to the `anthropic` Python SDK 1.x. Invocation metrics vanish from streams because 1.x skips event types it does not know, and `amazon-bedrock-invocationMetrics` is the only known case; code that merely filtered out those frames can be deleted. A `ValueError` while building the client points to a missing region, as the implicit `us-east-1` default is gone. Confirm the real region instead of guessing, then set `AWS_REGION` or pass `aws_region=` to `AnthropicBedrock()` or `AsyncAnthropicBedrock()`.

```bash
export AWS_REGION=us-east-1  # only if this is the region in use
```